Encrypted uploads don't all produce the same label result in Claude Enterprise Inference hooks, where file checks are in beta. When an encrypted PDF opens without a password, the AI security server normally sees `found` in `sensitivity_labels.type`, the field reporting how the Microsoft Purview label read went. For an encrypted ZIP, the usual value is `not_applicable`. Some encrypted files therefore fall outside a rule that denies only the `unreadable` answer.